To learn whether a Claude model keeps its thinking valid in the turns retained after on-demand compaction (beta `compact-2026-09-04`), consult the Availability section at `https://platform.claude.com/docs/en/build-with-claude/compaction-thinking-blocks`, which names the supported models and platforms. The Models API has a related field, read with the beta header, but it covers only on-demand compaction as such and says nothing about the thinking-preserving form. That field, which should not be used for this decision, is `capabilities.compaction`.